An empty report after filtering by project tag has two known explanations in Claude Platform's Usage and Cost Analytics API, which is in beta with the header `analytics-usage-cost-2026-08-24`. In the first, the letters of the value are right but their case is wrong, and the fix is to match the case, since tag values are case-sensitive. In the second, the value is attached to a key that was never created in the organization, and no usage can match it. Either way, the thing to inspect is the project tag filter's value and tag key.